A 40% lower running cost on typical workloads is what Anthropic claimed in October 2026 for Claude Opus 5.5 compared with Claude Opus 5. For Claude Sonnet 5.5 against Claude Sonnet 5, the figure was up to 30% less for most work. Both comparisons assume billing through usage, which remains the pricing model for Claude Enterprise after the launch of the unified Claude experience that merged chat and Cowork.